**Typefully: scheduling, publishing, and weekly planning**

Typefully's Claude marketplace listing includes timing and planning among the things a connected user can ask Claude to do. For timing there are two choices: schedule posts at the user's best times, or publish right away. For planning, the user can ask Claude to lay out the week ahead on the user's content calendar. The listing adds that nothing goes live immediately unless the user explicitly confirms it.